**Q: I'm new to valuation. How does the dcf-model skill get from a share price to enterprise value?**

It takes three formulas. The dcf-model skill, which Anthropic publishes in its financial-services GitHub repository for building discounted cash flow (DCF) models in Excel, defines the capital structure block of its WACC sheet this way:

```
Market Cap = Price × Shares
Net Debt = Total Debt - Cash
Enterprise Value = Market Cap + Net Debt
```

Price multiplied by shares outstanding gives market capitalization. Subtracting cash from total debt gives net debt. Adding those two results gives enterprise value (EV). In the template, price and shares link from the DCF sheet, while total debt and cash are entered as inputs. The EV figure then serves as the denominator for the equity and debt weights in the weighted average cost of capital.